A junior attorney once wrote "this should go to legal leadership" at the bottom of a contract review, and a week later nobody had picked it up. This time she wants her request to reach one person who can answer it.

The escalation-flagger skill in Anthropic's commercial-legal plugin, part of anthropics/claude-for-legal, tells Claude to be specific: name a person or role from the team's escalation matrix, the table of who approves what, and never something vague like "legal leadership." The draft it prepares for her covers four things: what the contract says, what the team's playbook of standard positions says, the options with a recommendation, and a decision-by date. The aim is that the approver can decide from the message alone, without pulling up the contract. She runs `/commercial-legal:escalation-flagger`, reviews the draft and sends it herself.